**For budgeting Claude Mythos 5.1 traffic, can I just read off the Claude Fable 5.1 rate limits?**

No. The Claude Fable rate limits on the Claude API don't cover the Mythos models, even where the version numbers match. Claude Mythos 5.2, Claude Mythos 5.1, and Claude Mythos 5 have their own set of limits, and the three models share it. Your Mythos 5.1 requests therefore draw on the same limits as any Mythos 5.2 or Mythos 5 requests from your organization. To see your organization's current limits, go to the Rate limits page in the Claude Console at `platform.claude.com/spending/rate-limits`.